The first in-house lawyer at a young company has no standard format for launch memos yet and wants to know what she will get if she runs a review anyway.

When no house format is specified, the launch-review skill of the product-legal plugin, in Anthropic's claude-for-legal repository, supplies a default template. It opens with the work-product header and a title, followed by the review date, launch date, reviewer, PRD link and, if a tracker is connected, ticket link. Six sections follow: Bottom line; Findings by category, with skip-noted categories at the bottom; Action items; Escalations; Notes for next time, for patterns that should update the risk calibration table; and Citation check. Action items form a table:

```markdown
| # | Item | Owner | Due | Blocking? |
|---|---|---|---|---|
| 1 | [specific] | [PM/eng/legal] | [date] | Yes/No |
```

The skill's stated goal is that a PM reads the review and knows exactly what has to happen before shipping.